**Got a 429 on refresh: does the sample wait for me?**

*I figured Anthropic's Linked billing refresh code would honor `retry-after` by itself, but I just got an exception.*

The waiting is your job. In Linked billing (Claude Platform OAuth beta), some refusals of the first request leave the refresh token intact: a `429`, a `503` refusal (one with a `retry-after` header and top-level `"type": "error"`), and any `4xx` except `invalid_grant`. For these, the Python sample does this:

```python
save_tokens(connection_id, tokens)
response.raise_for_status()
```

Saving the original `tokens` to your secret store removes the `on_hold` mark set before sending, and `raise_for_status()` raises `httpx2.HTTPStatusError`. After a `429` or `503` refusal, wait at least as long as `retry-after` says, then send again; back off if a `429` lacks the header. Other `4xx` errors need their cause fixed first.